**Predicting a manual control's result from what was attested**

Knowing which attestation is in effect on a manual Security posture control is enough to predict what the Claude Compliance API returns. Declaring it done (`completed`) yields `attested_completed`. Accepting the risk (`accepted_risk`) yields `attested_accepted_risk`. Either way the rating is `passed` and the attestation object is included. Declaring it failed (`control_failed`) yields `failed`, and the `attestation` field stays `null`. If nothing is in effect, the rating is `not_attested`, and the status is `not_attested` too, unless nobody can attest to the control, which is reported as `attestation_not_enabled`.